**Q: I'm looking around the Claude Console for a switch to turn on self-hosted Claude Managed Agents. How do I get it?**

You request access to self-hosted Claude Managed Agents by contacting your Anthropic account team. That team is the route for asking for it.

Before you write to them, check whether you're already covered. If you belong to a Claude Console organization that has access, sign in to the Claude Console at https://platform.claude.com and switch to that organization. If none of your organizations has access to self-hosted Claude Managed Agents, take the request to your account team.